**Automatic opening in Claude Code's `diff` mod**

The `diff` mod can open its pane of uncommitted changes by itself, on the main loop's first successful edit of a session. Three conditions apply: the fullscreen layout docks the pane beside the transcript, file checkpointing is on, and the terminal is wide enough. Wide enough means 144 columns when the person never chose and 110 when they kept the pane open before; a person who closed it is left alone. A subagent's edit or a shell command never makes the first ask. Nothing opens by itself where the surface does not report its layout or the session started in no repository.